To get a fresh summary of last week's team Slack messages each Monday at 9 AM, a person can simply tell Claude in any conversation what to do and how often. Claude might have clarifying questions, and when a confirmation appears, the person checks the name, schedule, and instructions before selecting **Schedule**. The result is a scheduled task in Claude Cowork. People whose message box shows **Chat** and **Cowork**, the legacy interface, instead select **Scheduled** in the left sidebar and then **New task > Create with Claude**.